# The life of an advice block in the message history

When an executor model consults an advisor model through the Claude advisor tool (beta, Messages API, type `advisor_20260301`), two blocks enter the assistant's content. A `server_tool_use` block records the call, and an `advisor_tool_result` block answers it. If a response holds the first without the second, the call is *pending*. That state arises under `stop_reason: "pause_turn"`, and also under `stop_reason: "tool_use"` when the executor called one of the application's own tools in the same turn.

Once the result exists, it travels with the conversation verbatim. In the Python SDK the entire content list goes back into `messages`:

```python
messages.append({"role": "assistant", "content": response.content})
messages.append({"role": "user", "content": "Now add a max-in-flight limit of 10."})

response = client.beta.messages.create(
    model="claude-sonnet-5",
    max_tokens=16000,
    betas=["advisor-tool-2026-03-01"],
    tools=tools,
    messages=messages,
)
```

Here `tools` is the same list that the first request used. With `claude-opus-5-6` advising this `claude-sonnet-5` executor, the result's `content` is an `advisor_redacted_result`, which is encrypted. The application returns it untouched, and on the next request the server decrypts the advice and renders it into the executor's prompt. Nothing about this round trip changes with the choice of advisor model.

The block can outlast the tool that created it. A later request may omit the advisor from `tools`, provided no call is pending, and the API keeps the historical blocks. It accepts them only while the `advisor-tool-2026-03-01` header is still sent. The header's reach stops at advisor result blocks. Thinking blocks are outside it, and removing the tool invalidates those already in the history, which can bring a 400 error.